`forceLoginOrgUUID` changed in Claude Code 2.1.354. When it is used together with `forceRemoteSettingsRefresh`, some sessions with a login from another organization no longer start. The fix is to log out and then log in again, in this order:

```bash
claude auth logout
claude auth login
```